**Reference: tools of the Subframe plugin for Claude**

Subframe is a visual UI design tool available as a plugin in the Claude marketplace. Using it requires a Subframe account. Its tools are reached through MCP (Model Context Protocol) tool calls, and no Subframe plan limits the number of those calls. The tools named in the marketplace listing fall into three groups.

**Designing, creating and editing.** Three tools begin with "design": `design_page`, `design_component` and `design_snippet`. Three begin with "create": `create_project`, `create_page` and `create_component`. Changes to existing work are covered by `edit_page` and `edit_component`, and the group also includes `duplicate`.

**Assets.** Fonts, icons and images each have a matching pair of tools, one to add and one to delete:

| Asset | Add | Delete |
|---|---|---|
| Fonts | `add_fonts` | `delete_fonts` |
| Icons | `add_icons` | `delete_icons` |
| Images | `add_images` | `delete_images` |

A seventh asset tool, `create_asset_upload`, completes this group.

**Deleting design objects.** Eight tools remove the objects that make up design work in Subframe:

- `delete_canvas`
- `delete_component`
- `delete_design_document`
- `delete_folder`
- `delete_page`
- `delete_project`
- `delete_snippet`
- `delete_theme`

The names follow a visible pattern. Asset tools such as `delete_fonts` use plural nouns, while the tools for design objects, such as `delete_page`, use singular ones. Pages and components appear in the most tool names, since each has a design, create, edit and delete tool.